An IT helpdesk agent built on the Claude API assembles its top-level `tools` list fresh for each ticket turn, sometimes in a different order, and alternates between two models to balance load. Almost nothing is ever read from its prompt cache.

Both habits are the most expensive kind of change. Prompt caching has three tiers: tools, system and messages. Adding, removing or merely reordering tool definitions invalidates all three. Switching to a different model does the same. These two are the only changes that force a full rebuild on every model; `thinking` and `effort` changes can also reach all tiers, but only on models that render the thinking configuration ahead of tools and system.

The helpdesk agent keeps its cache by sending identical tool definitions in a fixed order and staying on one model within a conversation.